**sec-default on `ui.log`, `env.get`, `env.set` and `wasm.compile`**

sec-default, a mod built into Claude Code, treats four events alike when the caller is a plugin in the organization's `prepend` or `append` tier. It continues each one past the `user` tier, where a person's installed plugins sit:

```
next.to(e, "append")
```

No user hook can rewrite or drop the plugin's `ui.log` line or `env.set` write, answer its `env.get` read, or read or replace the WebAssembly in its `wasm.compile`. From other callers these events pass, apart from `env.set` on a pinned variable.